**Can we limit which integrations a particular team uses in Claude Enterprise, or is it the same set for everybody?**

You can limit it by role. Connector permissions on a custom role determine which connectors that role can use, and also which individual tools on those connectors. To set them, go to Organization settings > Roles, open a role or click "Add role," and select the Connectors tab, located next to Permissions.

Setting connector permissions is optional, and a role you don't configure falls back to default behavior. These permissions only cover connectors that an Owner or Primary Owner has already added under Organization settings > Connectors and connected with admin credentials, so add the ones you want to govern first.